The Control Plane plugin for Claude covers both diagnosing a failure and acting on it, according to its marketplace listing. Diagnosis draws on four kinds of evidence: logs, events, metrics, and traces. After that, three actions on a workload are available: restarting it, rolling it back, or promoting it.